Claude Code Setup is used through requests written in ordinary language. The README of this Anthropic plugin, located at `plugins/claude-code-setup` in anthropics/claude-plugins-official, shows these usage examples:

```
"recommend automations for this project"
"help me set up Claude Code"
"what hooks should I use?"
```

The plugin's skill has Claude scan the codebase and recommend automations such as hooks, skills and MCP servers that fit it.